**Measuring Task Performance in a Claude Customer Support Agent**

A support chatbot built on the Claude API needs a definition of success before any code is written. Developers settle that definition together with the support team, then turn it into detailed evaluations with measurable benchmarks. The benchmarks fall into two families: how well Claude carries out its assigned tasks, and what effect the deployment has on the business. This passage covers four measures from the first family, using a car insurance chatbot as the setting.

*Query comprehension accuracy* asks whether Claude understood the customer. Reviewers read a sample of conversations and check Claude's reading of the customer's intent, the critical next steps, and what a successful resolution would look like. The goal is 95 percent or higher.

*Response relevance* asks whether the reply addressed the specific question or issue that the customer raised. Each response in a set of conversations gets a rating, and LLM-based grading, in which a language model does the rating, makes this practical at scale. The goal is 90 percent or above.

*Response accuracy* concerns general company and product information. It is judged against what Claude was given in its context, and the target is 100 percent.

*Content generation effectiveness* covers two judgments: whether Claude recognizes the moment to produce informational content, and how relevant that content is. For the insurer, this means identifying when to generate a quote and getting the quote right. Because a quote is vital to a successful interaction, this target is also 100 percent.

Comprehension and relevance therefore tolerate a small share of misses, while company facts and quotes are held to full accuracy.